Architects discuss building plans with an Opus-powered review tool for days at a time. The vendor now has a customer on Microsoft Foundry (hosted on Azure) and another on plain Amazon Bedrock, and both need old discussion summarized while the newest comments stay exact. Keep-tail compaction provides this on the Messages API, in beta with `compact-2026-09-04`: older turns become a summary block and recent turns follow it unchanged.

Claude Opus 5.5, Opus 5 and Opus 4.8 are listed on every supporting platform, so any of them serves both customers. Claude Opus 4.7 would suit the Bedrock customer only, since Microsoft Foundry (hosted on Azure) is the one platform omitting it. Claude Opus 5.6 and Opus 4.6 fit neither, because they are listed everywhere except those two platforms. Amazon Bedrock (bedrock-runtime) is a separate option that lists both.